**I forked a message thread and expected every cache breakpoint from earlier turns to be copied along. They're missing from the request. Bug?**

That's intended. Any time the Claude SDK thread helper sends earlier turns again, it strips the `cache_control` breakpoints those turns carried. The first turn after `thread.fork()` is one such case. A replay, where the full conversation goes out in a new create request, is another.

Four things are left exactly as you supplied them: your newest messages, `system`, `tools`, and the top-level `cache_control`. So a breakpoint on the message you're sending now survives, while one on a message from five turns ago doesn't. Message threads are in beta on the Messages API under the `message-threads-2026-08-12` header.